**I'm writing a parser for the Claude API's user profile list call. What is the top-level shape of the response, and which headers does the endpoint take?**

`GET /v1/user_profiles`, the List User Profiles endpoint, returns an object with two fields:

- `data`: an array of `UserProfile` objects, holding the profiles on the current page.
- `next_page`: a cursor string for fetching the following page, or `null` when no results remain.

Your parser should treat the body as an object, not a bare array, and should allow `next_page` to be either a string or null.

On the request side, the endpoint accepts two headers, both optional strings: `anthropic-version` and `anthropic-workspace-id`.